`toolRunner` is the method on `client.beta.messages` that starts the beta tool runner in the Anthropic TypeScript SDK, executing tools as Claude calls them. It receives `model`, `max_tokens`, `tools`, and `messages`, and with `await` it yields the final message. To read the text, loop over that message's `content` and take `block.text` from blocks whose `type` is `"text"`. Here `calculateSumTool` is a tool already defined with `betaTool()`.

```typescript
const finalMessage = await client.beta.messages.toolRunner({
  model: "claude-opus-5-6",
  max_tokens: 1024,
  tools: [calculateSumTool],
  messages: [{ role: "user", content: "What's 15 + 27?" }]
});

for (const block of finalMessage.content) {
  if (block.type === "text") {
    console.log(block.text);
  }
}
```